**We're porting a Claude integration from PHP to Java. Can I keep the exception names and only swap the imports?**

For the per-status classes, almost. The one that changes is 401: PHP's `AuthenticationException` becomes `UnauthorizedException` in Java. The location moves from the `Anthropic\Core\Exceptions` namespace to the `com.anthropic.errors` package.

These names are identical in both Claude API SDKs:

| Status | Class |
| --- | --- |
| 400 | `BadRequestException` |
| 403 | `PermissionDeniedException` |
| 404 | `NotFoundException` |
| 409 | `ConflictException` |
| 413 | `ContentTooLargeException` |
| 422 | `UnprocessableEntityException` |
| 429 | `RateLimitException` |
| 504 | `GatewayTimeoutException` |
| 529 | `OverloadedException` |

The broader classes need more care. PHP's `APIStatusException` and `APIException` don't appear under those names in Java, which has `AnthropicServiceException` and `AnthropicException`.